Before each frontend review, Noor pastes the same two checklists into her request to Claude Code, one for accessibility and one for performance. She would like a reviewer that arrives already knowing both.

A Claude Code custom subagent does this through the YAML frontmatter at the top of its markdown file in `.claude/agents`. The `skills` field lists which skills to load:

```yaml
---
name: frontend-security-accessibility-reviewer
description: "Use this agent when you need to review frontend code for accessibility..."
tools: Bash, Glob, Grep, Read, WebFetch, WebSearch, Skill
model: sonnet
color: blue
skills: accessibility-audit, performance-check
---
```

Noor first makes sure both skills exist in `.claude/skills`. When she delegates to this subagent, it has both loaded and applies them to every review. `Skill` stays in `tools` so that unlisted skills can still be invoked. If she already had a reviewer agent, she could add the `skills` field to its existing markdown file instead.